A tool call arrives at Tomás's invoicing server, built on the Model Context Protocol (MCP), and the user has never linked their account at the outside accounting service. Tomás wonders how to send that person off to approve access, and how to recognize the request when it comes back.

Under MCP version 2026-07-28, his server sends the client a URL mode elicitation request. Elicitation is the way a server asks for user input through the client, and URL mode directs the user to an external address. The request carries a URL that can start the third-party OAuth authorization flow.

Alongside it, the server can send `requestState`, an optional value that encodes information about the elicitation request and the user. Tomás includes it only if his server needs it. In the specification's non-normative example, the client sends `requestState` back when it retries the original tool call.